Last year a regulatory counsel at a health insurer missed the window to respond to a proposed rule because nobody had been assigned the decision. He wants the date and an owner captured the moment such a proposal turns up.

The reg-feed-watcher skill in the regulatory-legal plugin of Anthropic's claude-for-legal repository does this for every proposed rule (NPRM) classified at any tier above "skip". It extracts the comment deadline, which the Federal Register API returns as structured data, and includes it in the digest entry.

Logging has a condition. If comment tracking is enabled in `~/.claude/plugins/config/claude-for-legal/regulatory-legal/CLAUDE.md`, the skill also appends the NPRM to `comment-tracker.yaml` in the same folder. The new entry gets the status "undecided" and the default comment decision owner named in CLAUDE.md, so he needs tracking turned on for that entry to be created.